**Which Zoom Video SDK error numbers on Windows cover audio and video trouble, like a missing mic? And what is 7001?**

The missing microphone code is 4002, `ZoomVideoSDKErrors_Session_Audio_No_Microphone`. The Windows API reference in the partner-built Zoom plugin (anthropics/knowledge-work-plugins) groups four audio and video codes in the `ZoomVideoSDKErrors` enum: two audio errors numbered 4001 and 4002, and two video errors numbered 5001 and 5002, with 5002 being the video device error. Code 7001, the last entry of the enum, is `ZoomVideoSDKErrors_Dont_Support_Multi_Stream_Video_User`.

```cpp
// Audio/Video errors
ZoomVideoSDKErrors_Session_Audio_Error = 4001,
ZoomVideoSDKErrors_Session_Audio_No_Microphone = 4002,
ZoomVideoSDKErrors_Session_Video_Error = 5001,
ZoomVideoSDKErrors_Session_Video_Device_Error = 5002,

ZoomVideoSDKErrors_Dont_Support_Multi_Stream_Video_User = 7001,
```